**Q: I write hooks and maintain our Claude Code telemetry dashboards. Can a hook tell which model is running, and can I compare models across providers?**

Claude Code 2.1.345 helps with both. Tool, permission and Stop hooks now receive two more fields: `model` and `context_window.context_window_size`.

For OpenTelemetry, the release added three things:

- `canonical_model`, which names a model the same way on every provider.
- The cost and the context window size of each request.
- An event for plugins that don't load.

For your cross-provider comparison, `canonical_model` is the one to use, since a given model carries the same name there whichever provider served it.